**Expired or reused `request_uri` in Claude Platform OAuth**

A `request_uri` is the value that the pushed authorization request (PAR) endpoint issues in Claude Platform OAuth (beta). It lasts 10 minutes and is single use. Once it has expired or been used, `auth.claude.com` displays an error page and does not redirect the browser, so no `error` parameter arrives at the app's redirect URI. The app has to begin again with a new pushed authorization request.